**Where to find worked examples before adding caching to an app**

Someone who has noticed that their Claude Messages API calls resend the same long system prompt may want examples to study before marking anything with `cache_control`, the field that turns on prompt caching. Anthropic collects detailed examples, along with best practices, in a recipe aimed at people new to the feature. It is part of the Claude Cookbook, and its address is https://platform.claude.com/cookbook/misc-prompt-caching.